**Assessing readiness before a life sciences AI pilot**

Anthropic's Enterprise AI Transformation Guide for Life Sciences holds that successful adoption begins with an honest assessment of where an organization stands. Its tool for this is the Life Sciences AI Adoption Index, a self-assessment completed before the first pilots in order to find a starting point.

The Index covers nine dimensions: executive commitment, data infrastructure, technical capabilities, regulatory and compliance readiness, change management, cross-functional collaboration, AI and ML maturity, validated data and IP governance, and budget and resources. For each one, the organization places itself at one of three levels. Building foundation corresponds to a score of 1–2, Growing capability to 3–4, and Transformation ready to 5–6.

A scoring guide then links the result to a recommended course. At 30 to 48 points, readiness is high, and the advice is to launch a comprehensive program with multiple pilots across functions. A score of 16 to 29 points signals moderate readiness: the organization begins with three to five strategic pilots while it addresses foundational gaps. Between 8 and 15 points, the band called building readiness, the organization should secure executive sponsorship and establish governance first, and only then launch one or two narrow pilots.

The guide pairs the assessment with a 90-day pilot roadmap that fits inside a single quarter. Days 1–30 are called "Start and scaffold," Days 31–60 "Prove," and Days 61–90 "Scale." According to the guide, ninety days is enough time to lay the foundation, prove value with real users and earn the mandate to scale, without compromising the rigor that regulated science demands.